**When a participant leaves my Zoom Video SDK web session, I just delete their tile from the page. That's all the cleanup needed, right?**

No, one step is missing. The event-handling guide for the Zoom Video SDK for Web, included in the partner-built Zoom plugin in Anthropic's knowledge-work-plugins repository, says to clean up on `user-removed` by detaching the departing participant's video. `user-removed` is the event that fires when a participant leaves. The guide's handler removes the participant's UI and also calls `stream.detachVideo()` with that person's `userId`:

```javascript
client.on('user-removed', (payload) => {
  payload.forEach(user => {
    removeParticipantUI(user.userId);
    stream.detachVideo(user.userId).catch(() => {});
  });
});
```